A sales call often changes the deal itself: the stage advances to "Demo Scheduled", the close date shifts, or a rival belongs in the competitors field. These opportunity updates can be requested in the same conversation where the call activities are being logged to Salesforce. The user states the changes in a follow-up prompt, and Claude in Chrome, the browser extension open to all paid plan users, edits the opportunity record.